**The "not found" errors under `paused_reason.error.error`**

`environment_not_found_error`, `file_not_found_error`, `session_resource_not_found_error`, `skill_not_found_error` and `vault_not_found_error` make up the five "not found" variants of `paused_reason.error.error`. That attribute belongs to the `anthropic_beta_deployment` data source of the Anthropic Terraform provider and holds the failed run's error, inside the `paused_reason` attribute that explains why a Claude Managed Agents deployment is paused.

```text
paused_reason.error.error.environment_not_found_error
paused_reason.error.error.file_not_found_error
paused_reason.error.error.session_resource_not_found_error
paused_reason.error.error.skill_not_found_error
paused_reason.error.error.vault_not_found_error
```